**`kubectl get pods -l anthropic.com/role=sandbox`: choosing pods for the ping test**

This command lists the sandbox pods of self-hosted Claude Managed Agents in the `cma` namespace, along with their addresses:

```bash
kubectl -n cma get pods -l anthropic.com/role=sandbox -o wide
```

It is the first step of the ping test, which shows whether pings bypass the cluster's network policies. From the output, select two pods that are running and in which no session has run a command. Short of two? Start two sessions of an agent without tools, then send a message to each.